A Claude Enterprise team looking at a moved project will see its findings, each with the status it had, but will not see the record of past scans or the schedules that were set up before. That split is how the move to the latest version of Claude Security worked: per Anthropic's changelog entry of November 23, 2026, findings and their status were copied, while scan history and schedules were left out.